Confirm before data is deleted, reject a write based on an outdated read, show a question in a modal, let read-only searches run concurrently: a harness, the code that handles tool calls for a Claude API agent, may want any of these. An opaque bash command string serves them poorly. They correspond to the four reasons for promoting an action from bash to a dedicated tool, which are a security boundary, staleness checks, rendering and scheduling.